Kwame, a DevOps engineer, spots what looks like duplication. The `code-review` plugin's skill already lists a commenting tool in its `allowed-tools` frontmatter, the settings block at the top of the skill, and his workflow names that same tool again. He opens a cleanup branch to remove the second mention.

He should leave it in place. The Claude Code GitHub Action starts the MCP server that posts inline comments only when `--allowedTools` in the `claude_args` input names `mcp__github_inline_comment__create_inline_comment`. An MCP server is the process that supplies that tool to Claude. The skill's own frontmatter entry does not cause the action to start it, so the workflow needs this line under `with:` in the `anthropics/claude-code-action@v1` step:

```yaml
claude_args: '--allowedTools "mcp__github_inline_comment__create_inline_comment"'
```